**`file_id` in Skills responses**

A `file_id` is what a Claude response carries after a Skill creates a document. Skills are packages of instructions, executable code and resources that give Claude specialized capabilities. According to the Claude Skills Cookbook (skills/README.md in anthropics/claude-cookbooks), when Skills produce Excel, PowerPoint, PDF or similar files, the response returns `file_id` attributes, and the Files API must be used to download those files. The cookbook lays out four steps: Skills create files during code execution, the response includes a file_id for each created file, the Files API downloads the actual content, and the developer saves it locally or processes it as needed.